**Q: My workshop sub-agent is useless unless certain tools are switched on. Is there somewhere to record that?**

There is, and using it is optional. Anthropic's Agent SDK workshop (anthropics/agent-sdk-workshop, Python) has a dict called `SUBAGENT_REQUIRES` that maps a sub-agent's name to the list of tool categories it needs in order to be useful. A category is the middle part of a tool name in the `mcp__category__tool` pattern. Add your sub-agent as a key and list its categories. One with no tool dependencies gets an empty list, like the translator here:

```python
SUBAGENT_REQUIRES: dict[str, list[str]] = {
    ...
    "translator": [],  # no tool deps — works from prompt alone
}
```

Enabling a sub-agent without its listed categories produces a non-fatal warning from the runner.